On the back of the M5Stack Cardputer-Adv is a download-mode button, and pressing it is the one physical step in onboarding the device for the Code-with-Claude Makers kit. The user presses it while Claude gives guidance; Claude does the cloning, device detection, firmware flashing and app installation. This guided button press is part of the flow in Anthropic's cwc-makers plugin for Claude Code.